A litigation partner remembers that a witness statement exists somewhere in a matter but cannot recall the folder. He wants to know whether Claude can search for it and then read it. His firm stores matter documents in HighQ, and the HighQ plugin for Claude lists 18 tools in its Claude marketplace entry. Six of them bear on his problem. The search tool is `search_content`. For files and folders there are `list_files`, `list_folders`, `get_file_metadata` and `get_file_text`. The plugin also includes `list_favourites`. With these, the plugin has tools to search HighQ content, list files and folders, and fetch a file's metadata or its text. Access is read-only and, according to the listing, always follows his existing HighQ permissions.